Two similar-looking strings were scribbled on a whiteboard at a company that makes a crossword-clue editor, and the developer could not remember which went where. He wanted `claude-opus-5-6` to open and correct clue files, and his draft request had the dated string sitting in the `name` field.

In a Messages API request, Claude's text editor tool uses the two strings for different purposes. The tool is named `str_replace_based_edit_tool`, so that value belongs in `name`. The dated string, `text_editor_20250728`, identifies the version of the tool and belongs in `type`. In the Python SDK the entry looks like this:

```python
tools=[
    {
        "type": "text_editor_20250728",
        "name": "str_replace_based_edit_tool",
    }
]
```

The name turns up again in responses: when Claude asks to view or edit a clue file, the `tool_use` content block carries `"name": "str_replace_based_edit_tool"`.